AI Fluency for Students, a Claude Academy course, is direct about the cost of learning with AI: doing it genuinely takes more effort than taking shortcuts. The course describes this as the harder path and names what it produces, which is real understanding, skills, capability and confidence. Those results serve the student in exams, in interviews and in a career.